**New to the Claude Java SDK. Can I define my structured outputs class inside another class, or does it need to stand alone?**

Either works, with one condition: a nested schema class has to be `static`. The two allowed forms are a top-level class and a `static` nested class.

```java
static class BookList {
    public List<String> books;
}
```

The rule comes from how responses become Java objects. The Claude Java SDK uses the Jackson Databind library (`com.fasterxml.jackson.databind`) to deserialize Claude's JSON response into an instance of your class. Jackson is unable to instantiate a non-static inner class, so nesting `BookList` without the `static` keyword leaves it unable to build the object. If you've already written a plain inner class, add `static` or move it to the top level.